"Is it just a URL swap?" asks a junior engineer at a pet-boarding reservations company. His ticket says to move a maintenance job off `/v1/organizations/tunnels`, and he has changed only the path.

Two more edits remain. That path is the previous Admin API surface for MCP tunnels on Claude Platform (research preview), now marked deprecated. Moving to the Tunnels REST API means updating the path, the beta header and the scope of the Workload Identity Federation (WIF) token:

| Item | Old | New |
| --- | --- | --- |
| Path | `/v1/organizations/tunnels` | `/v1/tunnels` |
| `anthropic-beta` | `mcp-tunnels-2026-05-19` | `mcp-tunnels-2026-06-22` |
| WIF token scope | `org:manage_tunnels` | `workspace:manage_tunnels` |

He should finish the header and scope changes before shipping. The existing job can keep running in the meantime, because the old surface continues to work during a migration window.